**Q: My laptop has several kinds of Claude credentials configured. How does the `ant` CLI decide which one to use?**

The Anthropic CLI (`ant`) checks sources in a fixed order, and the first match wins:

1. `ANTHROPIC_API_KEY` or `--api-key-stdin`
2. `ANTHROPIC_AUTH_TOKEN` or `--auth-token-stdin`
3. The profile named by `--profile` or `ANTHROPIC_PROFILE`
4. Workload Identity Federation env vars
5. Claude Models on Google Cloud (Anthropic managed) settings
6. Claude Platform on AWS settings
7. Microsoft Foundry settings (`ant` 2.6.0 or later)
8. Amazon Bedrock settings (`ant` 2.15.0 or later)
9. The active or default profile on disk

A profile is a stored login. One exception applies from `ant` 2.17.0: the `--profile <name>` flag makes a request ignore `ANTHROPIC_API_KEY`, `ANTHROPIC_AUTH_TOKEN` and `ANTHROPIC_BASE_URL`.